`basicdocs-freelancer-us` is a component of the Basic Docs plugin for Claude that deals with IRS forms for a freelancer or contractor paid by US clients. Four forms appear in its Claude marketplace description: the W-9, the W-8BEN, the SS-4 for an employer identification number, and the 1040-ES for estimated tax. The component explains what each form asks and fills it. The plugin's listing adds that Basic Docs is not legal advice and hands nothing in.